**`Authentication failed` in a federation exchange**

`Authentication failed` is the message of the `401` `authentication_error` response that the Claude API returns when it rejects a Workload Identity Federation exchange, the step in which a workload trades its identity token for an access token. The response is opaque and does not state the cause. To see the deny reason, open the authentication history page in the Claude Console at `platform.claude.com/keys/workload-identity?tab=history`.